**Can a customer key's record be removed after offboarding?**

Not once the key has been attached. A platform might archive the customer's workspace and delete their user profile, and Anthropic's record of the key would still be undeletable. This applies to customer-held keys in Enterprise Frontier Safeguards (EFS) on Claude Platform. The irreversible action is the key attach to the customer's linked workspace. When such a workspace is created with the Admin API, the key is given in the `external_key_id` field.